**Worked example: investigating a failing app with the Nimbus Land plugin**

Suppose a developer has already deployed an app through Nimbus Land, the hosting plugin in the Claude marketplace, and a page has begun to fail. The plugin's listing says that Claude keeps an app running after deployment, and the situation below is matched to the abilities and tool names that the listing gives.

*Is the app up?* The listing says that Claude checks status and reads logs. The tool names for apps are `list_apps`, `get_app`, `get_app_health` and `get_app_logs`.

*What went wrong?* Reading errors is another listed ability. The plugin's monitoring tools include `list_errors` and `get_error`, along with `list_traces`, `get_trace` and `list_incidents`.

*Did the last build succeed?* Claude also reads build logs, according to the listing. Three tools carry builds in their names: `list_builds`, `get_build` and `get_build_logs`.

*Is the configuration or the database at fault?* The tool list offers `get_env` and `list_databases`.

Imagine that the cause turns out to be a missing environment variable, meaning a named configuration value, together with a migration that never ran. The listing covers both fixes. Claude sets environment variables, with secret values staying masked, and it runs one-off commands such as migrations. It can rebuild the app as well.

To look at visitors and page performance afterwards, the remaining monitoring tools are `get_traffic`, `get_analytics` and `get_browser_vitals`.